A review team lead, Oskar, lets flagged Claude messages pile up and works through them in batches. His tool stores only message IDs and refetches the content whenever someone opens a case. He wonders how long that refetching will keep working.

Every item returned by Get Review Item (`GET /v1/compliance/review/items/{item_id}`, a beta Compliance API endpoint in the Claude API) has a `content_expires_at` field in date-time format:

```json
"content_expires_at": "2019-12-27T18:11:19.117Z"
```

Read the item, and save any copy you need, by this time. The timestamp isn't a promise of availability until then, because the item can stop being readable sooner.

Scheduling a batch for the last hour before `content_expires_at` is therefore risky. If Oskar's team needs the content later, his tool should save its copy at the first successful read.